Cost basis work in TRES Finance through Claude Code begins with authentication and with establishing which organization is involved. The call for this is `get_viewer`, made without arguments, and the organization name is checked with the user whenever it is ambiguous. These instructions form Step 1 of tres-cost-basis, the TRES Finance plugin skill that goes on to check the strategy and run the calculation.